A team behind an IT help-desk bot plans to move from Microsoft Foundry hosted on Anthropic to Foundry hosted on Azure. Their bot runs Claude Opus 4.6 and condenses each ticket's chat when the ticket changes hands. They assume that "Foundry" means one set of models.

The summarizing step uses on-demand compaction, the beta Messages API feature that returns a signed summary when a request sets the `compaction` parameter with the `compact-2026-09-04` header. Its model support on Foundry depends on hosting.

Foundry hosted on Azure lists no Claude Fable or Claude Mythos model, and it omits Opus 5.6, Opus 4.7, Opus 4.6 and Sonnet 4.6. Foundry hosted on Anthropic lists all of those, with Claude Mythos Preview as the one exception. To keep the feature, the team can stay on Anthropic hosting with Opus 4.6, or move and switch to an Azure-listed model such as Claude Opus 4.8 or Opus 5.5.